The `anthropics/anthropic` Terraform provider, which is in beta, sorts its Claude API resources into two kinds, and each kind asks for its own credential. Organization types, including `anthropic_workspace` and `anthropic_federation_rule`, require an organization-level credential, for example a login with the `org:admin` scope. Managed Agents types, including `anthropic_beta_agent` and `anthropic_beta_vault`, require a credential that acts in one workspace, for example a plain `ant auth login` or a workspace-scoped API key.